**Q: How many tools come with the Ordinal connector for Claude, and how are they named?**

The Claude marketplace listing for Ordinal, a LinkedIn-first social media platform for B2B teams, shows 24 tools. Every name begins with the prefix `ordinal_`, followed by one of four verbs: create, get, list or manage. By verb, there are three create tools, six get tools, ten list tools and five manage tools. Examples include `ordinal_get_workspace_context`, `ordinal_get_linkedin_profile` and `ordinal_list_subscribers`, along with `ordinal_create_post` and `ordinal_manage_labels`.